A business serving customers may want conversations handled autonomously by AI agents, live help for the human agents working next to them, and insight from conversations about where it should improve. Those three functions (autonomous AI agents, real-time guidance for human agents, and conversation intelligence) make up the customer experience platform from Cresta, according to Anthropic's October 5, 2026 article on the company.